In a spreadsheet kept by a car-rental support team, one tab holds the company-wide Claude caps, another holds the chatbot workspace's exceptions, and a formula works out which number applies. The developer wants to drop the formula.

The Claude Rate Limits API does that merge on request. Its workspace list endpoint accepts an optional query parameter, `include_inherited`:

```
/v1/organizations/workspaces/{workspace_id}/rate_limits?include_inherited=true
```

With `true`, one request returns the workspace's applicable limits: the overrides stored on the workspace alongside the values inherited from the organization. The default is `false`, so leaving the parameter off returns overrides only. The value has to be a boolean, and anything else produces a 400 error.

The endpoint belongs to the Admin API. A Console Admin API key, an access token with the `org:admin` scope, or a personal or service account key scoped to the organization authenticates the call. Workspace keys don't.